An organization's usage tier is the level that defines its Claude API limits. Placement is automatic and rests on two inputs, usage history and account standing, and the tier can rise over time as the organization uses the API. The limits published for each tier are the standard ones. When those are too low for a workload, the organization can request higher limits.